Someone who builds or runs applications on BlueField DPUs or ConnectX networking devices can find a set of skills for that hardware in the Claude marketplace. The skills span development, deployment, operation, and debugging of such applications. They come together in one plugin, whose marketplace page offers an "Add to Claude" link. That plugin is called NVIDIA DOCA, and its address is claude.com/marketplace/plugins/nvidia-doca.